Enabling Resumable Messages, a beta capability of the Claude Messages API, lets one turn span several requests. It also changes how an application responds to some values of `stop_reason`, the field that says why Claude stopped generating. For `max_tokens`, `tool_use`, `pause_turn`, `refusal` and `model_context_window_exceeded`, such a request follows the Resumable Messages steps in place of the usual stop-reason steps and code samples.